A quality gate can show no difference between two prompts for a Claude app while a second measure registers a change. That happened in one measured ablation, a test that runs a prompt with and without a suspect block: the held gate came out exactly even, and the partial-credit diagnostic shifted anyway. Reading the even gate score as proof that the variants behave identically would overstate the result. The term for this limit is that a tie is metric-relative.